Lowering `memory_sync_interval` (TypeScript `memorySyncIntervalMs`, Go `MemorySyncInterval`) on an `EnvironmentWorker` involves a trade-off for self-hosted Claude Managed Agents sessions (beta). The option is the shortest time between memory store syncs. A smaller value shortens the stretch during which another session reads outdated memories, and it also produces more requests to the memory store. It doesn't create a fixed delivery time. An edit made in one session appears in a second running session only once both have synced, so the delay varies.